**Q: I added a plugin to our URL-hosted marketplace and now people can't add plugins in Claude Desktop. What did I miss?**

Check `manifestSha256`. If you set it, you must update it every time your plugin list changes, or people can't add plugins.

That warning came with Claude Desktop v19.39161.1 (December 17, 2026), which improved the Plugins page on third-party deployments for marketplaces whose `source` is `url`. After that release, the page shows all plugins at once, and a plugin is downloaded only when someone adds it or a policy installs it. A faulty plugin also no longer hides the others in the marketplace.